A mobile developer uses one Claude Code slash command to commit, push and open a pull request. Today it stops for approval on a push that carries `--force`, a step that used to go through on its own, and she wonders whether her settings were reset.

The command itself changed. Claude Code 2.1.229 (August 12, 2026) altered `/commit-push-pr` so that git and gh commands with dangerous flags are no longer auto-approved. The flags named as examples were `--force`, `--amend` and `--no-verify`, and the list was not given as complete. On 2.1.229 or later, she should expect `/commit-push-pr` to leave such commands unapproved, read the command Claude wants to run, and decide whether to allow it.